Retries and occasional variance in ordering should be expected from Zoom Phone webhooks, so a handler needs idempotency (repeat deliveries handled without repeat effects) keyed by event ID or call identifiers. It should reply fast with `200` or `204` and do its processing asynchronously. If events seem to be missing, look at the subscription scope and the webhook logs before concluding that delivery failed. This guidance is from "Forum-Derived Top Questions (Phone)", a reference in the partner-built Zoom plugin for Claude.